The create request for a scheduled deployment in Claude Managed Agents (beta) combines two things: the session configuration needed for execution and a `schedule`, spelled `Schedule` in the C# and Go SDKs. Within the session configuration, agent configuration and environment configuration are required. Files, GitHub repositories, memory stores, and vaults are accepted as optional additions.